**Planning to send anything Claude Opus 5.6 declines over to a Sonnet model as a backup. Does that count as a supported fallback?**

No Sonnet model is on the permitted list. For Claude Opus 5.6, the permitted fallback models are these three:

- `claude-opus-5-5`
- `claude-opus-5`
- `claude-opus-4-8`

Retrying a refused request (one whose response has `stop_reason: "refusal"`) on another model is possible, and you choose between two approaches. Server-side fallback is a beta feature that you enable on a supported platform with a beta header and the `fallbacks` parameter. Client-side fallback runs in your application, through the SDK middleware or retry code that you write. Under server-side fallback, `general_harms` and `reasoning_extraction` refusals stand even when fallback models are named.